A museum's tour-guide assistant keeps exhibit notes between sessions on Claude Managed Agents. A curator tool lists those notes, but some rows carry nothing except a path, and code that expects a file size on every row breaks on them.

Those rows are not damaged files. The notes sit in a memory store (public beta), a set of small text documents that outlives individual sessions. In the Python SDK, `client.beta.memory_stores.memories.list(store_id, ...)` returns two kinds of entries. A `Memory` entry, with `type: "memory"`, is an actual text file. A `MemoryPrefix` entry, with `type: "memory_prefix"`, has just a `path` and is a directory-like node that appears when listing hierarchically.

The curator tool should check `type` first, drawing prefixes as folders and memories as files. The SDK sends the `agent-memory-2026-07-22` beta header on this call by itself.